**Q: Building an internal dashboard tile for Claude Code activity. The Usage and Cost Analytics API has "usage" in its name, so that's the one, right?**

The name is tempting, but for reporting on Claude Code use from a program, call the Analytics APIs. That family reports either Claude Code use or how people use Claude in Claude Enterprise, and your tile needs the first of those.

The Usage and Cost Analytics API has a different subject: token usage and cost, for a Claude Console or a Claude Enterprise organization. It suits a second tile about tokens and spend, should you want one. As with any of Claude's administrative APIs, get the credential for your program first and then write the calls.